"Run one task well" is a part of Claude Academy's "Introduction to Claude Tag" course, and its lesson is "Write a request Claude can work with". The next part widens the scope under the heading "Expand Claude's ownership to larger tasks and ongoing work". Two lessons make it up: "Expand what Claude owns" and "Review your team's habits". The course quiz comes after them.